Claude Code sometimes changes models without being asked, and it avoids excluded models in most such cases. If automatic model fallback occurs, the destination is either a permitted model or your Default model. If plan mode would upgrade to a model that is off limits, Claude Code picks an allowed version or leaves the session on its current model. Disallowed entries in a fallback model chain are discarded. What counts as permitted here is defined by the administrator's `availableModels` setting.